**Team rule says no beta features. Are programmatic tool calling and input examples off the table?**

*Our lead blocks anything under `client.Beta` from shipping. I'd love to let code execution call our tools and to attach sample inputs, but I assumed both were experimental.*

Both clear your rule in the Anthropic Go SDK. They are plain fields on `anthropic.ToolParam`, used with no beta namespace and no beta header. `AllowedCallers` is a `[]string` and drives programmatic tool calling, where code execution is the caller of your tool. `InputExamples` is a `[]map[string]any` of sample inputs.

```go
AllowedCallers: []string{"code_execution_20260120"},
InputExamples:  []map[string]any{{"order_id": "A-1001"}},
```

Your existing `client.Messages.New` call and `[]anthropic.ToolUnionParam` slice stay as they are. A tool that sets `AllowedCallers` needs `CodeExecutionTool20260120Param` declared beside it in `Tools`.